**When a mod order in your own Claude Code settings has no effect**

An ordering list for plugin mods in `~/.claude/settings.json` goes unread if the machine has managed settings or a `managed-mcp.json` file, or if the session's credential is a Team or Enterprise `/login`. Putting the list in `.claude/settings.json`, `.claude/settings.local.json`, or a file passed with `--settings` doesn't help, since Claude Code ignores it in all three. Managed settings, which the organization deploys, are read without those conditions. These rules govern both `prependPlugins` and `appendPlugins`.